**Q: I have thousands of text chunks in a Hugging Face dataset and want them searchable by a Claude agent. What's a working pattern for loading them into Pinecone?**

Work in batches: embed a slice of rows, then upsert it (write it to the index). The Claude Cookbook tutorial "Claude RAG agents with LangChain v1" (March 14, 2024, Python, `pinecone-client` 3.1.0) loaded 20,000 arXiv chunks 100 at a time:

```python
data = dataset.to_pandas()
batch_size = 100

for i in range(0, len(data), batch_size):
    i_end = min(len(data), i + batch_size)
    batch = data.iloc[i:i_end]
    ids = [f"{x['doi']}-{x['chunk-id']}" for _, x in batch.iterrows()]
    texts = [x["chunk"] for _, x in batch.iterrows()]
    embeds = embed.embed_documents(texts)
    metadata = [
        {"text": x["chunk"], "source": x["source"], "title": x["title"]}
        for _, x in batch.iterrows()
    ]
    index.upsert(vectors=zip(ids, embeds, metadata, strict=False))
```

`dataset` is `jamescalam/ai-arxiv2-chunks`, converted to a pandas dataframe for easier handling. `embed` is a LangChain `VoyageEmbeddings` object using `voyage-2`, and `index` is the connected Pinecone index.